# Migration note: moving a Go tool runner from threshold to on-demand compaction

A Go service runs Claude Sonnet 5.6 through the SDK tool runner and has relied on threshold compaction (`compact_20260112`). The team now wants on-demand compaction (beta `compact-2026-09-04`), where the application asks for a summary block at a time it chooses by calling `CompactBeforeNextTurn()` on a runner created with that beta.

**Remove the old edit first.** The runner leaves `ContextManagement` (`context_management` in the API) off the compaction request it builds, but that does not let the two mechanisms coexist. With a compaction edit in that field, the runner can't compact on demand, so one runner gets one kind.

**Keep the output controls.** `StopSequences`, `OutputConfig.Format` and a `ToolChoice` of type `any` or `tool` are rejected by the API on a compaction request. The runner withholds them for that call and resumes sending them afterward. If one of them triggers a 400 there anyway, move to the latest SDK version.

**Add a size estimate.** The sum of `input_tokens` and `output_tokens` in the last response's `usage` approximates the next request. Under prompt caching, `input_tokens` covers only what follows the last cache breakpoint, so `cache_read_input_tokens` and `cache_creation_input_tokens` belong in the sum too. The token counting endpoint, given the same messages, is the alternative.

**Extend error handling.** Both compaction requests and requests carrying a block can fail outright. Most 400s explain in their message what to remove or resend. Some add an `error.details.error_code` beginning with `compaction_`, while parameter errors, such as a field incompatible with `compaction`, have only the message. A 529 `overloaded_error` coded `compaction_unavailable` signals a transient server problem producing or reading a block, and a retry is the fix.